**`name`, `strict`, `input_examples`, `defer_loading`, and `allowed_callers` on the browser entry**

These options are restricted on the browser use tool's declaration in the Claude API. The tool is an Anthropic-defined client toolset, a single `tools` entry that supplies many member tools your application runs. Client toolsets don't support a `name`, `strict: true`, `input_examples`, `defer_loading` placed on the entry itself, or a code execution caller in `allowed_callers`. Sending any of them returns `invalid_request_error`. An entry with only the type avoids all five:

```json
{ "type": "browser_toolset_20260801" }
```